Setting both `temperature` and `top_p` in one Claude API request is not allowed on Claude Opus 4.1, so a developer has to choose one parameter or the other. The model with this rule was released on August 5, 2025. It builds incrementally on Claude Opus 4, with improved performance and enhanced capabilities.